**Decision guide: which Office apps get the Claude add-in**

Anthropic's claude-for-msft-365-install plugin generates add-in manifests, the XML files uploaded to Microsoft 365 Admin Center, one per host. Excel, Word and PowerPoint share one manifest, while Outlook has its own. How much editing an admin does depends on which apps are wanted.

**Are Excel, Word and PowerPoint all in scope?** Generate the shared manifest with the `office` host argument and supply the configuration as `key=value` arguments:

```bash
node "${CLAUDE_PLUGIN_ROOT}/scripts/build-manifest.mjs" office manifest.xml \
  gcp_project_id=<value> \
  gcp_region=<value> \
  auto_connect=0 \
  ...
```

**Is Outlook out of scope?** Do nothing extra. An organization that wants Excel and PowerPoint without Outlook has nothing to strip from `manifest.xml`, because Outlook lives in a separate file. Skipping the generation of that file is enough.

**Is PowerPoint out of scope?** This one takes a manual edit, since PowerPoint is inside the shared manifest. It appears there as the host `Presentation`, and it is declared in two parallel lists:

| List | How PowerPoint is marked |
|---|---|
| Top-level `<Hosts>` | `Name="Presentation"` |
| The list under `<VersionOverrides>` | `xsi:type="Presentation"` |

Remove the `<Host>` element from both lists. Deleting it from one alone leaves the manifest inconsistent. The entry under `<VersionOverrides>` spans several lines, so delete the entire `<Host xsi:type="Presentation">...</Host>` block from its opening tag through its closing tag.